Was clinical data required for a comparable cleared device, of what type, and with what sample size? Was it tested on the bench, in animals or in humans? Claude records these answers for every predicate device it pulls from the FDA 510(k) Database. Alongside them go the identifying details (K-number, device name, manufacturer and clearance date), the indications for use, and the design, materials and mechanism that make up the technological characteristics. This extraction list belongs to the 510(k) Research Track in the clinical-trial-protocol skill, part of Anthropic's anthropics/healthcare repository.